# How to harden a streaming client for structured outputs on Claude Sonnet 5.6

These steps apply to Messages API code that streams responses from `claude-sonnet-5-6` while using structured outputs (a JSON schema for the response) or strict tool use (tools marked `strict: true`).

1. **Upgrade the SDK.** Move to its latest version before changing the response-handling code.
2. **Lengthen short idle timeouts.** Claude Sonnet 5.6 delivers this output in larger pieces, and as many as 30 seconds can pass between events. A 10-second idle timeout, for example, could close a healthy stream.
3. **Track which tool calls finish.** A call that never receives its `content_block_stop` event is unfinished. Don't execute it, and don't include it in the next request. A stream with such a call can end with an `error` event.
4. **Branch on the stop reason before anything else.** Execute tool calls only when it is `tool_use`, and accept a JSON output only when it is `end_turn`.
5. **Add a bounded retry for mismatches.** In rare cases the response doesn't fit the schema and can stop with `schema_enforcement_failed`. Discard it and try again, up to a limit. On Amazon Bedrock, expect an error instead of this stop reason.
6. **Parse the final `text` block.** Earlier `text` blocks can hold incomplete JSON. Access fields by key, since their order might differ from the schema's.
7. **Retry 429 and 529 errors.** The API can return either one while compiling a JSON output schema.

If the same Python or TypeScript codebase also calls `client.messages.parse()`, wrap that call in error handling, because it can raise a JSON error.